A conference organizer has three requests for the same Zoom webinar: the web team wants one caption format, the video editor wants another, and the speakers want readable text. Her developer would prefer to produce all of them in one pass.

The multi-format transcript example in the Zoom plugin's RTMS skill (anthropics/knowledge-work-plugins) generates VTT, SRT and TXT simultaneously. It first makes a folder named after the stream ID:

```javascript
const streamId = payload.rtms_stream_id;
const baseDir = `recordings/${streamId}`;
fs.mkdirSync(baseDir, { recursive: true });
```

Then, each time `client.onTranscriptData` delivers a segment, the example reads the speaker from `metadata.userName` and builds an entry containing `${userName}: ${text}`. It appends that entry, in each format's own layout, to `transcript.vtt`, `transcript.srt` and `transcript.txt` using `fs.appendFileSync`. All three files sit in `recordings/${streamId}` and grow together while the webinar runs.